A yoga studio owner has paid for reports before that listed revenue, leads, ads, products and reviews in separate boxes. After reading them she still had to work out for herself what had happened that month.

The growth-pulse skill in Anthropic's Small Business plugin includes a step aimed at that gap, titled "Find the actual story." The skill first computes five views: channel trend, funnel conversion, campaign return, product performance and customer sentiment. It then tells Claude that five views on their own are still a dashboard, and that the job is to connect them. One connection it lists is customer sentiment dropping while revenue holds, which only appears when two views are read together.

The instruction for the write-up is specific: "Look for the single sentence that explains the period. Lead with it." The studio owner's page is meant to open with that explanation.